Anjali maintains a proxy product that companies place between their developers and model providers. Customers have begun asking whether her product could offer the same Claude Code features as Anthropic's own self-hosted option, and she wonders whether she would have to guess how it communicates.

Anthropic addressed developers in her position on June 29, 2026, when it introduced the Claude apps gateway for Amazon Bedrock and Google Cloud. It wrote: "We're also publishing the protocol the gateway uses, so other gateway developers can implement the same features."

The Claude apps gateway is a self-hosted control plane for Claude Code, and Anthropic lists five things it handles: identity, policy, telemetry, routing, and spend caps. Anthropic's stated purpose in publishing the protocol was to let builders of other gateways, such as Anjali, implement those same features.